A finance analyst at a publishing house is preparing a quarterly review. His director has asked how much of the company's Claude usage is attributed to users and how much to other kinds of identity. He needs a label by which to sort the rows.

In the Claude API's beta organization Analytics API, `BetaAnalyticsActorType` supplies that label. It is defined as the "Kind of identity a row's usage is attributed to," and it takes one of four string values:

- `"api_actor"`
- `"federated_actor"`
- `"service_account_actor"`
- `"user_actor"`

Because the list has four values, his spreadsheet needs four categories. Rows marked `"user_actor"` answer the first half of the director's question. Rows marked `"api_actor"`, `"federated_actor"` or `"service_account_actor"` make up the other half, and he can show them together or separately.